**Why the login host has to be listed too**

A data engineer wants Claude Code sessions to query a reporting API that issues tokens from a separate login host. He stored the app's secret for the self-hosted Agent Proxy and listed only the API host, and his requests are refused.

His credential type is OAuth 2.0 client credentials. With a secret reference, a `secret:<id>` pointer to an entry in the proxy's secrets file, the stored value is the client secret. The entry's `allowed_hosts` must list both the token URL's host and every host the credential is used for. If either is missing, the proxy refuses the request.

```yaml
reports-client-secret:
  material: file:/etc/agent-proxy/secrets/reports-client-secret
  allowed_hosts: [login.example.com, api.example.com]
```

The same rule covers any private key, including one for OAuth 2.0 JWT bearer.